Yusuf picks a different model with `/model` in Claude Code each day, and each morning his new session is back on the company's choice. The command even tells him `Your organization's default (<model>) applies on restart`.

His Claude Enterprise admins set an organization default model (Claude Code v2.1.196 or later) and configured it to override user selection. With override on, the default outranks the `model` value in user, project, and local settings. A model saved through `/model` holds for the current session only, and new sessions return to the organization default. The message appears when a member's selection differs from that default.

Override has limits. In the terminal, a new session still begins on the model given by the `--model` flag, `ANTHROPIC_MODEL`, managed settings, or `--settings`. Launching with `--model sonnet`, for instance, starts Yusuf on Sonnet, provided his organization allows it.